**Two apps that look alike in testing and diverge afterward**

Compare two new Linked billing apps in the Claude Platform OAuth beta. During testing they follow identical test user and spend cap rules. Later, one goes live without Anthropic's review. It publishes with client authentication set up but without a homepage, domain proof or the redirect URI rule, and its live edits save with no confirmation, domain check or review. That app's organization gets invoices from Anthropic for API usage and buys no prepaid credits, so it has invoiced billing.